**Calling Get Claude Code Managed Settings Configuration with curl**

Get Claude Code Managed Settings Configuration, a beta Claude API endpoint for Claude Enterprise organizations only, can be called with curl to retrieve the managed settings mode and RBAC Group order:

```bash
curl https://api.anthropic.com/v1/organizations/claude_code/managed_settings/configuration \
    -H 'anthropic-version: 2026-10-21' \
    -H 'anthropic-beta: ce-claude-code-managed-settings-2026-10-06' \
    -H "Authorization: Bearer $ANTHROPIC_API_KEY"
```

Here `$ANTHROPIC_API_KEY` holds an organization-level Admin API key with the `read:claude_code_managed_settings` scope. Dropping the `anthropic-beta` header makes the request return `404`.